A translation bureau's reporting script computes a translator's "messages outside the project" by subtracting the project total from the overall chat total. In late November 2026 it printed a negative number.

Both totals come from List User Activity in the Claude Enterprise Analytics API. A fix for undercounted project activity, scheduled for November 24, 2026, changed that endpoint when filtered by `project_id`: `message_count` and `distinct_conversation_count` can be higher, `last_activity_date` can be later, and more users can appear.

Without the filter, some of those messages count in `chat_cowork_unified_metrics.sessions.message_count`. A user's chat `message_count` can therefore be higher with the filter than without it, and the subtraction is unreliable. The fix applied to data for November 20, 2026 (UTC) and later, so counts already pulled for those days can change. Earlier days were not recounted.